`thinking: {type: "adaptive"}` is the Claude API request parameter that turns on adaptive thinking:

```
thinking: {type: "adaptive"}
```

With this setting in the request, Claude controls two things itself: when it thinks and how much it thinks. It is the parameter to use in an agent whenever the developer wants that control to sit with Claude. Confirm that the chosen model supports adaptive thinking before relying on it.